**List RBAC Group Claude Code Managed Settings**

`GET /v1/organizations/claude_code/managed_settings/rbac_groups` is a Claude API endpoint that returns the RBAC Groups in an organization that have Claude Code managed settings. An RBAC Group is one of the organization's groups, identified by an ID beginning with `rbac_group_`. Results are sorted by precedence, so the first entry is the group with the highest precedence. The endpoint belongs to the Claude Code Managed Settings API, which is in beta and is offered only to Claude Enterprise organizations.